While going through records of how Claude was used at her company, a security analyst finds an activity that carries an ID. She wants the name behind that ID so that her report is readable.

Anthropic's Claude changelog explains the lookup for the Compliance API. To look up a name from the ID on an activity, she uses a Compliance Access Key, the credential for this request, and the key must have this scope:

```
read:compliance_user_data
```

A scope is a permission attached to the key, so her first step is to confirm that her key carries `read:compliance_user_data`. The instruction appears in the changelog entry announcing that the Compliance API's local session endpoints are generally available for Claude for Microsoft 365 sessions in Excel, PowerPoint, Word, and Outlook, an entry listed under the Enterprise account type.